**Worked example: provisioning Claude Managed Agents resources from a Ruby script**

A team has to provision its Managed Agents resources programmatically, so it writes a setup script with the Anthropic Ruby SDK. Without that constraint, it would follow the recommended setup, where the `ant` CLI handles the control plane (creating and updating agents and environments) and application code handles only the data plane (sessions that use a stored agent ID).

The script begins with a cloud environment. Its networking type is `limited`, and both package managers and MCP servers are allowed.

```ruby
require "anthropic"

client = Anthropic::Client.new

environment = client.beta.environments.create(
  name: "my-dev-env",
  config: {
    type: "cloud",
    networking: {type: "limited", allow_package_managers: true, allow_mcp_servers: true}
  }
)
puts environment.id # env_...
```

Next comes the agent, the object on which `model`, `system_` and `tools` are set. This one sets the first two.

```ruby
agent = client.beta.agents.create(
  name: "Coding Assistant",
  model: :"claude-opus-5-6",
  system_: "You are a helpful coding assistant."
)
```

To try the pair out, the team starts a session, identifying the agent with the typed hash:

```ruby
session = client.beta.sessions.create(
  agent: {type: "agent", id: agent.id, version: agent.version},
  environment_id: environment.id
)
```

Writing `agent: agent.id` would also be valid. If a later run needs another model, prompt or tool list, the team can pass `agent` in its `agent_with_overrides` form, which affects that single session.